Eighteen models can summarize early turns while keeping the latest ones word for word on the platform with the longest support list. They are Claude Haiku 5.5; Claude Sonnet 4.6, 5, 5.5 and 5.6; Claude Opus 4.6, 4.7, 4.8, 5, 5.5 and 5.6; Claude Fable 5, 5.1 and 5.2; Claude Mythos 5, 5.1 and 5.2; and Claude Mythos Preview. That platform is the Claude API, and the feature is keep-tail compaction, a beta of its Messages API.